**Keeping a selection highlighted and reading a transcript in Claude Code**

Text selected with the mouse in Claude Code's fullscreen mode remains highlighted after Esc is pressed, while the key still interrupts or dismisses as it normally does. In the transcript, lists, inline code and highlighted code blocks display in what the user typed, matching how replies look. Sessions that are titled automatically get a brief, specific name ("Login button bug") instead of a sentence repeating the request. The release that introduced all three changes was Claude Code 2.1.234.